The tone table in the Common Room plugin's compose-outreach skill covers, among other contexts, re-engagement and executive outreach. Re-engagement, for a contact who went dark, calls for a casual, low-pressure tone: the message is short, acknowledges the gap and makes an easy ask. Executive outreach calls for a formal, concise, outcome-focused tone, and the approach is to "Lead with business impact, not product". The plugin is a partner-built one in Anthropic's knowledge-work-plugins repository.